When a bundled local MCP server needs the user to choose a folder during installation, declaring the setting with `type: "directory"` makes the host show a native folder picker. A value that should be kept in the OS keychain gets `sensitive: true`. Settings are labelled with `title` and `description`, can be marked `required`, and can have a `default` such as `"${HOME}/Documents"`. All of these live in the `user_config` block of an MCPB manifest, which Anthropic's build-mcpb skill (mcp-server-dev plugin) describes as install-time settings shown in the host's UI.